# Questions and answers: dispatching to a Claude Code self-hosted environment from CI

Claude Code self-hosted environments, in public beta on Team and Enterprise plans, can be tested by a script that dispatches a session, meaning that it creates one from the command line.

**Which command dispatches a session?**

```bash
claude -p "<prompt>" --environment <environment-id> --output-format json
```

**How does the CLI know which repository to use?**
It auto-detects the repository from the `origin` remote, so the command must run inside a git checkout. The optional `--ref <branch>` flag picks a named ref as the base for the session's checkout.

**Which version supports these flags?**
Both `--environment` and `--ref` need Claude Code v2.1.224 or later on the machine running the script. The runner has the same floor.

**Does the output include Claude's answer?**
No. The command exits before Claude replies. In the standard test recipe, a Stop hook on the runner writes each turn's final reply to a local file and the script reads it there. For that reason the recipe expects an environment and runner that are already set up, with CI starting the runner on the script's own host. Runners on separate infrastructure are treated as remote test runners.

**What outcomes should the script handle?**

| Outcome | Output | Exit status |
|---|---|---|
| Session created | One JSON line such as `{"ok":true,"session_id":"session_...","title":"...","url":"...","pool_id":"..."}` | |
| Creation failed | `{"ok":false,"error":"..."}` | 1 |
| Some earlier errors | Message on stderr, no JSON line | 1 |

**Can the script always parse JSON after a failure?**
It can't. Errors such as a missing prompt, or cloud sessions being unavailable for the organization, leave no JSON line, so the script should also capture stderr.